**Q: I subscribed to an MCP event type today. Since there are cursors, I assume I can rewind to last week's events and never miss anything?**

Neither assumption holds under SEP-3415, the Model Context Protocol (MCP) Events Extension (created 2026-10-05, status Final). A cursor is an opaque, server-defined value that lets a client resume after a disconnect, and cursors represent "now" and forward. The extension has no mechanism to replay events from before subscription time, so last week's events are not reachable through it.

Guaranteed delivery is also out of scope for this revision. Even after you subscribe, replay is optional per event type, and `truncated: true` signals that events were skipped.